**Telling whether a tool in a hook comes from an MCP server**

A TypeScript Agent SDK hook can learn that a tool was supplied by an MCP server from a provenance field on its input. This works on Agent SDK v0.3.274 or later, in hooks for `PermissionRequest`, `PermissionDenied`, `PreToolUse`, `PostToolUse` and `PostToolUseFailure`. The value has the type `McpServerProvenance` and appears for tools from an MCP server under the optional key `mcp_server`.

```typescript
function isMcpTool(input: PostToolUseHookInput) {
  return input.mcp_server !== undefined; // Agent SDK v0.3.274 or later
}
```